**Contents of `tools` for programmatic tool calling**

The `tools` array for programmatic tool calling on the Claude API holds the code execution tool, at version `code_execution_20260120` or later, together with your custom tools. Each custom tool has a `name`, a `description`, an `input_schema` and an `allowed_callers` list, which states the contexts that may call it. A good description says what the tool returns. In the Python SDK:

```python
tools=[
    {"type": "code_execution_20260120", "name": "code_execution"},
    {
        "name": "query_database",
        "description": "Execute a SQL query against the sales database. Returns a list of rows as JSON objects.",
        "input_schema": {
            "type": "object",
            "properties": {
                "sql": {"type": "string", "description": "SQL query to execute"}
            },
            "required": ["sql"],
        },
        "allowed_callers": ["code_execution_20260120"],
    },
]
```